"If we cap the archive job, does its share sit idle all day?" asks the product lead of a radio station's transcript search. The station's Claude API organization has 2,000,000 input tokens per minute (ITPM) for its model, and the archive indexer, in its own workspace, is about to be limited to 1,500,000.

Nothing is set aside for the limited workspace. The other workspaces get the remainder of the organization's limit plus whatever the limited one leaves unused:

| Archive workspace uses | Left for other workspaces |
| --- | --- |
| 1,500,000 (its limit) | 500,000 |
| 1,000,000 | 1,000,000 |
| 0 | 2,000,000 |

Live search thus has 500,000 of the organization's limit while the indexer runs flat out, and all 2,000,000 while it is stopped. Per-workspace rate limit configuration isn't available on Claude Platform on AWS.